**Text editor tool on cloud platforms**

*We reach Claude through Google Cloud today and may add Bedrock. I was told the text editor tool only works on Anthropic's own API. True?*

That's mistaken. The text editor tool, which lets Claude view, create and edit text files, is available through the Messages API with stable status on all of these platforms:

- Claude API
- Amazon Bedrock
- Amazon Bedrock (bedrock-runtime)
- Claude Platform on AWS
- Claude Models on Google Cloud (Anthropic managed)
- Claude Models on Google Cloud (Google managed)
- Microsoft Foundry

Your Google Cloud setup is covered whether it is Anthropic managed or Google managed, and both Amazon Bedrock options support the tool as well.